Mei, an operations lead at an equipment-leasing firm, is tired of analysts switching between their AI assistant and separate screens for business data, risk figures and account tasks. She wants to know whether the credit work itself could happen inside the AI-driven process. The D&B Finance Analytics listing in the Claude marketplace addresses this directly.

The listing says the product combines four things: D&B business intelligence, financial risk insights, predictive analytics and workflow capabilities. By combining them, it says, organizations can bring credit and portfolio management processes directly into AI-driven workflows. It adds that teams can move from insight to action through the portfolio management and workflow capabilities available within D&B Finance Analytics. Mei's firm would need a D&B Finance Analytics license before her analysts could use it.